A podcast-editing service hosts its agent's notification handler as a FastAPI app under uvicorn. The developer wrote a cleanup routine, yet on restart the server sits waiting on long requests and the cleanup seems never to begin.

For a webhook-triggered self-hosted worker in Claude Managed Agents (beta), the Python handler's shutdown routine cancels in-flight tasks so work items can upload changed memory files:

```python
async def shutdown() -> None:
    for task in inflight:
        task.cancel()
    await asyncio.gather(*inflight, return_exceptions=True)
```

Here `inflight` is the set of running tasks. The place to await `shutdown()` is the ASGI lifespan shutdown, which in FastAPI is the code after `yield` in the lifespan function. Uvicorn runs that hook on SIGTERM, but it first lets open requests finish, which explains the delay. Setting uvicorn's `--timeout-graceful-shutdown` option puts a bound on that wait.